SSH is one of Claude Code's four execution environments, the machines where Claude edits files and runs commands. In it, code runs on a remote machine that the user can log in to over SSH, such as a dev box or the user's own VM. The user works on the code stored on that machine from the desktop app, inside what Claude Code calls an SSH session.